It is the last week of the quarter, and Darnell, a bookkeeper on Claude Max, expects to burn through his weekly allowance by Wednesday. He wants to know whether anything can carry him to Friday, and what would finally make Claude stop.

With usage credits enabled on his paid plan, Claude keeps answering once any included limit is fully used. That covers a five-hour session limit, the weekly limit, and the separate Fable weekly limit on Max and Ultra. At that point his requests switch to pay-as-you-go pricing on usage credits. Two things end the continuation: reaching the monthly spend limit he set, or running his credit balance down to nothing while auto-reload, the setting that buys more credits automatically below a chosen threshold, is off. Darnell can check both settings in Settings > Usage before Wednesday.